**Q: There's no `spendLimits.create()` in my editor's autocomplete, and no `update()` either. How do I write a spend limit for my organization?**

The method is called `set`. In the Anthropic TypeScript SDK, organization spend limits are a beta resource at `client.beta.organization.spendLimits`, and that resource offers `set` in place of the `create` and `update` pair you may know from resources such as `client.beta.organization.workspaces`.

```ts
const limit = await client.beta.organization.spendLimits.set({ ...params });
```

The call sends POST /v1/organizations/spend_limits and returns a `BetaSpendLimit`. Its signature takes only the params object, with no positional spend limit ID, unlike `retrieve(spendLimitID)` and `delete(spendLimitID)` on the same resource.